Priya maintains a recipe publisher's editorial assistant, which reaches the content database over a Claude Enterprise MCP tunnel. While repairing a wrong tunnel ID, she asked for a token to run the install's setup component against the right tunnel. Calls work again, and she wonders whether that token can be left alone.

It can't. The cleanup after correcting a tunnel domain or ID has one step that is always done: revoking each setup token obtained for the correct tunnel, unless it's already revoked.

An Owner or Primary Owner performs the revocation. That person opens **Organization settings > Tunnels** in claude.ai, goes to the correct tunnel's page, and revokes each such token under **Setup tokens**. The step applies whether or not a second tunnel was involved, so Priya sends the Owner a list of every setup token she received during the repair.